The reference custom tool loop, the async Python client pattern in Claude Managed Agents, honors approvals that the current process never sent. An earlier run of the same process can approve a call, and so can another client, provided its `user.tool_confirmation` is the first one processed for that call. The same route is open to a script that can use an API key, a Claude API access token or a self-hosted worker's cloud credentials: it can approve its own call. Such credentials must stay out of the script's reach.